An investment firm that already has slides in its own template and needs them updated can work straight from its Excel pack: Claude refreshes the slides in that existing template directly from the pack. Anthropic mentions this option for investor relations teams in the decks and factsheets use case of its guide "The AI investment firm."